After noticing last year's prices in the prompt, a bakery chain's developer calls off a bulk Claude job that was writing seasonal menu cards. The confirmation message never prints, because the code compares the status with the British spelling "cancelling".

In the TypeScript SDK, the Message Batches API's `cancel` method takes the batch's `id` and returns the batch with `processing_status` set to `"canceling"`, written with a single l:

```typescript
const stopped = await client.messages.batches.cancel(messageBatch.id);
if (stopped.processing_status === "canceling") {
  console.log("Cancel request sent");
}
```

`messageBatch` is the object returned when the batch was created. The same spelling applies to individual requests: those that were canceled show up in `client.messages.batches.results()` with `result.result.type` equal to `"canceled"`. The developer collects their `custom_id` values, corrects the prices, and submits those menu cards again in a new batch.